Gamma launched its AI-powered presentation app in March 2023 with a video that quickly went viral. "Ever since then, it's been a runaway train," co-founder Jon Noronha said in Anthropic's customer story about the company. The story reports that users immediately loved Gamma for two main use cases. One was generating presentations from scratch, and the other was iterating on slide content and design.